# Questions about linking Claude API calls to a Ruby application's traces

**Our app already records OpenTelemetry spans, one per operation. What makes Claude API spans join those traces?**

The method depends on how the request is sent. With the Anthropic Ruby SDK, make the call while one of your spans is open. With raw HTTP or a different client, put the trace context into the request headers yourself.

**Which libraries does the SDK route load?**

Both the Anthropic SDK and the OpenTelemetry SDK:

```ruby
require "anthropic"
require "opentelemetry/sdk"
```

**What does the resulting trace look like?**

It has three nested levels. Your span is outermost, the span from the Anthropic SDK is inside it, and the API span is inside the SDK span. The wrapper is an `in_span` block on `tracer`, your application's OpenTelemetry tracer:

```ruby
tracer.in_span("summarize_issues") do
  # ... send the session event ...
end
```

**The comment in that block mentions a session event. Which Ruby method sends one?**

Session events are sent with `client.beta.sessions.events.send_`, where `client` is an `Anthropic::Client`. The method is reached through the `beta` namespace, and its name ends in an underscore. Calling it inside the `in_span` block gives the nesting described above.

**One of our jobs reaches the Claude API through a plain HTTP library. How is it connected?**

Inject the trace context of the active span into the headers that the request will carry. The context identifies the trace and span that the request belongs to. In the line below, `headers` holds the outgoing request's headers:

```ruby
OpenTelemetry::Trace::Propagation::TraceContext.text_map_propagator.inject(headers)
```

This step is for calls made without the Anthropic SDK, whether by raw HTTP or through another client.